The question to ask before tracing a Claude workload is which platform and API it uses; the model it calls does not decide the answer. A request to `claude-opus-4-8` and one to `claude-mythos-5-2` are equally eligible, as support spans every model. Platforms differ, however: Microsoft Foundry lists the Messages API alone, while the Claude API lists Managed Agents too. This model-independent, platform-dependent feature is OpenTelemetry tracing, which captures each request as a trace built from spans, the individual steps such as model requests and tool uses.